The Open Targets connector for Claude helps prioritize drug targets using safety data. When a user asks something like "Are there known safety events associated with targeting PTGS2?", the Open Targets Platform provides safety information drawn from multiple sources. The user can explore that information in more detail and compare it for different targets.